A limited lifetime for a file in the Claude Files API is chosen at the moment of upload, and the clock begins running then. A Java developer who uploads a draft PDF and wants it to expire a week later passes 604,800 seconds to the builder method `expiresInSeconds` on `FileUploadParams`. With Anthropic Java SDK 2.56.0 or later, the upload goes through `client.files()` and needs no beta header. Expiry does not guarantee that the file is deleted.

```java
FileUploadParams params = FileUploadParams.builder()
    .file(Paths.get("/path/to/doc.pdf"))
    .expiresInSeconds(604800L)
    .build();
FileMetadata draft = client.files().upload(params);
```